**Q: We have several examiners taking the same measurements, and I worry they'll drift apart. Does the NIH/FDA template in Anthropic's clinical-trial-protocol skill address that, or staff training generally?**

It addresses both, in Section 10.1.8 of the template in the anthropics/healthcare GitHub repository. Each site's Standard Operating Procedures (SOPs) for quality management should describe staff training methods and how such training will be tracked. If applicable, they should also describe calibration exercises conducted prior to and during the study. Those exercises train examiners and maintain acceptable intra- and inter-examiner agreement, meaning consistency within one examiner's results and between different examiners.